**First day with Claude Managed Agents. Could someone show me a small working request that creates an agent, no SDK?**

A minimal agent body has a name, a model and a tools list. This curl request creates one on `claude-opus-5-6` with the agent toolset `agent_toolset_20260401`:

```bash
curl -X POST https://api.anthropic.com/v1/agents \
  -H "Content-Type: application/json" \
  -H "x-api-key: $ANTHROPIC_API_KEY" \
  -H "anthropic-version: 2026-10-21" \
  -H "anthropic-beta: managed-agents-2026-04-01" \
  -d '{
    "name": "Coding Assistant",
    "model": "claude-opus-5-6",
    "tools": [
      {
        "type": "agent_toolset_20260401",
        "default_config": { "permission_policy": { "type": "auto" } },
        "configs": [
          { "name": "web_fetch", "enabled": false },
          { "name": "web_search", "enabled": false }
        ]
      }
    ]
  }'
# -> { "id": "agent_abc123", ... }
```

Both web tools are off here, and the `auto` permission policy means that a tool call can pause for your approval. Keep the `id` from the response, because `POST /v1/sessions` needs it.